**Section 8.3.4 of Anthropic's clinical trial protocol skill: assessment and follow-up**

Section 8.3.4, as Anthropic's clinical trial protocol skill lays it out, has adverse events (AEs) assessed at each study visit per the Schedule of Activities and reported immediately by participants between visits. Investigators elicit AEs by asking, "Have you had any health problems since your last visit?", and symptoms that participants volunteer also count. Follow-up lasts until resolution, stabilization or a determination that the event is unlikely to resolve. An AE ongoing at study completion is followed until resolution or for at least 30 days after the last dose, and a serious adverse event (SAE) until resolution or stabilization.